**Decision guide: choosing a built-in tool on Claude Platform**

Before writing a custom tool for Claude, check whether Anthropic already ships the capability. Built-in tools cover common needs and come in two kinds: server tools, which execute on Anthropic's infrastructure, and client tools, which execute where your own code runs.

| What you need | Choose | Kind |
|---|---|---|
| Answers from the internet, with citations | Web search | Server tool |
| The full content behind a URL | Web fetch | Server tool |
| Python written and run in a sandbox | Code execution | Server tool |
| Information that Claude reads and writes across sessions | Memory | Client tool |
| A persistent shell in which Claude executes commands | Bash | Client tool |

**Web search or web fetch?** Pick web search to look something up on the internet and get cited results. Pick web fetch to retrieve everything at a given URL.

**Code execution or bash?** The question is who hosts it. Code execution runs in Anthropic's sandbox. With bash, your application runs the shell itself, and Anthropic does not.

**What does memory ask of you?** You provide the storage. Four of the SDKs include a helper that handles Claude's memory calls against that storage.

**What if one hosted tool is not enough?** When you want Anthropic to host more than a single capability, look at managed agents. They take the hosted-by-Anthropic idea behind server tools and apply it to the whole agent.

**Nothing fits?** Custom tools remain available for capabilities that no built-in tool covers.